`QUERY` names the AI Companion feature of the Zoom Meeting SDK for Windows that provides AI Q&A, meaning questions and answers, about the meeting. The asset it generates is a transcript. The partner-built Zoom plugin for Claude documents it in its Windows AI Companion guide, which also lists `IMeetingAICompanionQueryHelper` as the current helper for AI Q&A about meeting content. That helper is reached through the getter `GetMeetingAICompanionQueryHelper()` on `IMeetingAICompanionController`, the SDK's controller for AI Companion.